**Textbook passage: closing the turn after a failed action**

With the Claude API's browser use tool (`browser_toolset_20260801`), one turn can contain a batch of calls to member tools, the individual actions such as `left_click`, `type` and `key`. The executor, meaning the application code that drives the browser, owes an answer to each call whether or not it ran.

Take a batch of four calls in which the second targets an element reference that the page no longer has. The first call gets its normal result. The second gets an `is_error: true` result, and its wording matters because Claude reads it on every supported model, `claude-haiku-5-5` for example. `Error: ref_3 is stale or not found on the current page. Re-read the page to get fresh references.` states a cause and a remedy. The same principle favors naming the URL and the 30-second timeout of a failed navigation over a bare `Error: navigation failed`.

Calls three and four are skipped, and each receives:

```json
{
  "type": "tool_result",
  "tool_use_id": "toolu_01FkP8rTz6uYh2mNq4LsXw7v",
  "toolset_name": "browser",
  "is_error": true,
  "content": "Not executed: an earlier action in this turn failed."
}
```

An executor that returns only the first two results moves the problem from one error category to the other. A reported execution failure is information that Claude can adapt to within the conversation. A member `tool_use` from an earlier turn with no matching `tool_result` is a malformed request, and the API rejects it with `invalid_request_error` before Claude runs, so the carefully worded message about `ref_3` is never read.